Additions turning into subtractions, or the reverse, point to inconsistent sign conventions in a Leveraged Buyout (LBO) model, and the cure is to apply the template's own convention everywhere. An opening balance that differs from the previous period's closing balance signals a roll-forward that doesn't tie, which is resolved by checking period-to-period links. Totals that should match but don't are resolved with a plug, one item computed as the difference. All three pairings are listed as common errors by the lbo-model skill in the model-builder plugin of anthropics/financial-services.